The `component_instance` message goes from server to client over WebSocket in the design spec for the anthropics/claude-agent-sdk-demos email agent, titled UI State and Components Specification. It signals that a component instance was registered and should be rendered in the chat. Components in this design are React components that display UI state, the agent's persistent structured data. The message carries a `ComponentInstance` in `instance` and a `sessionId` string, written in TypeScript as:

```typescript
{
  type: 'component_instance',
  instance: ComponentInstance,
  sessionId: string
}
```